Computer use on the Claude API and Google Cloud has to go through `computer_toolset_20260801` once an agent leaves Claude Sonnet 5 for the next Sonnet. The same move turns a forced `tool_choice` into a 400 and binds thinking blocks to their model and conversation. With the advisor tool, three models are refused in the advisor role: Claude Sonnet 5, Claude Opus 4.7 and Claude Opus 4.8. Together with the 400 for disabled thinking, these are the breaking changes of Claude Sonnet 5.5.